# Decision guide: Code tab features by how people sign in to Claude Desktop

Use this guide for Claude Desktop v18.35363.2 (2026-12-04) and the Code Mode notice of 2026-12-02.

**Do you want to keep Code Mode off?** The notice said that this experimental feature was coming to the Code tab and would stay off for anyone who doesn't turn it on. An organization-wide block had to be deployed before computers update.

| Situation | What to deploy |
| --- | --- |
| People sign in with a Claude account | `CLAUDE_CODE_EXPERIMENTAL_CODE_MODE` set to `0` in your existing Claude Code managed settings. Code Mode goes off in the terminal too. |
| Third-party provider deployment | `REPL` added to `disabledBuiltinTools` |
| Both | Both settings |
| People on outside accounts or their own provider | The `0` value through an MDM policy or a managed settings file |

If the managed settings are new, add `parentSettingsBehavior` with the value `"merge"` to keep Desktop's policy. On Windows, expect a new managed settings file to stop WSL sessions until you allow them.

**Do you want to start a session from your phone without picking a folder?** Turn on Sessions with no folder, a setting that the release added. It lets your phone or claude.ai start a Remote Control session on your computer with no folder chosen. It is off by default, and neither third-party deployments nor installs under a HIPAA restriction have it.

**Do you want to see an SSH host's Claude Code settings?** Use the list of saved SSH connections that the release added to the `settings.json` page in Settings. It's missing in third-party deployments, where `allowedWorkspaceFolders` is set, and where a HIPAA restriction applies.